`server_tool_use` blocks in the Claude API do not always arrive together with their results. A single response may hold a client `tool_use` block, meaning a request for your code to run a tool, alongside a `server_tool_use` block that no result block answers. That server tool call, to a tool that Claude runs internally, has not completed yet. Its result block comes in a later response.